An engineering manager, Dana, is deciding how to connect her team's AI assistant to their error-monitoring account. This week the developers only want to read about failures. She is wary of an assistant changing alarms or removing dashboards that took months to tune.

Honeybadger's official MCP server, listed as the Honeybadger plugin in the Claude marketplace, leaves that choice to the user. The listing states: "Grant read-only or read/write access to your account." There are two levels, and the person connecting the Honeybadger account picks one. The choice matters because the plugin's tools include ones that retrieve data, such as `get_fault` and `get_dashboard`, alongside ones that make changes, such as `create_alarm` and `delete_dashboard`. Dana can grant read-only access for the investigation that her developers want, or read/write access if the assistant is meant to make changes in the account.